**I've got a workspace ID for Claude Platform on AWS and a TypeScript project. What do I install, and where does the ID go?**

Install the Anthropic TypeScript SDK's package for Claude Platform on AWS, which provides the `AnthropicAws` client. It is available in beta.

```bash
npm install @anthropic-ai/aws-sdk
```

There are two ways to supply the workspace ID. You can pass it as `workspaceId` to the `AnthropicAws` constructor, or you can set the `ANTHROPIC_AWS_WORKSPACE_ID` environment variable:

```bash
export ANTHROPIC_AWS_WORKSPACE_ID="your-workspace-id"
```

The environment variable is convenient if you'd like to keep the ID out of your code. Amazon Bedrock is handled by another package, `@anthropic-ai/bedrock-sdk`, so check that the one you installed is `@anthropic-ai/aws-sdk`.